The initiating-coverage skill's Task 3 valuation workflow, in anthropics/financial-services, computes implied enterprise value (EV) from precedent transactions as the target's LTM (last twelve months) EBITDA times the precedent median LTM EV/EBITDA multiple. The trading-comps step instead uses NTM (next twelve months) EBITDA. According to the workflow, precedent multiples are typically 10-20% higher than trading comps because of control premium and synergies. Its made-up example is:

```
Implied EV (Precedent) = $500M × 15.8x = $7,900M
```